**An operation that lives in your application, not in the built-in toolset**

Checking stock in your own inventory system is something only your application can do, and none of the eight built-in tools in Claude Managed Agents (beta) is dedicated to it. The fitting feature lets you describe the operation and decide what it hands back, while the choice of timing and arguments stays with Claude. Anyone who has defined client tools for the Messages API will recognize the pattern. In Managed Agents, this kind of definition is called a custom tool.